**Can I drop `tools` from the follow-up call?**

*Anthropic Python SDK. Claude already chose `web_fetch` and my `run_command`, so resending the definitions seems redundant.*

Keep them. In a turn that mixes server and client tools, the server tool is still waiting to run, and a Claude API resume request that no longer defines it fails with a 400 ending ``but no `web_fetch` tool was provided``. With `tools` and `messages` from the first request, and `tool_results` holding one `tool_result` block per client `tool_use` block, the follow-up is:

```python
if response.stop_reason == "tool_use" and tool_results:
    continuation = client.messages.create(
        model="claude-opus-5-6",
        max_tokens=4096,
        tools=tools,
        messages=[
            *messages,
            {"role": "assistant", "content": response.content},
            {"role": "user", "content": tool_results},
        ],
    )
```

The condition sends this request only when Claude stopped for your tools and you have results to return.